Keiko wiped her home directory while rebuilding her laptop. The next day, the team's Claude Code dashboard showed her as a brand-new user, and her old history sat under a different identifier.

The dashboard groups on `user.id`, an attribute in Claude Code's OpenTelemetry export. Outside Claude apps gateway sessions, this value is a random anonymous identifier that Claude Code generates on first run and stores in `~/.claude.json`. It contains no personal information and is not derived from the Claude account. Deleting the file produces a new, unrelated value on the next run, which is what happened to Keiko. No setting controls the attribute.

To group by account instead, the dashboard owner can use `user.account_uuid` or `user.account_id`. Both are present when the user is authenticated and `OTEL_METRICS_INCLUDE_ACCOUNT_UUID` stays at its default of true.